**Worked Example: A Session With the 8am MyCase Plugin**

This walkthrough strings together example prompts from the marketplace listing for 8am MyCase, the plugin that connects Claude to 8am's legal practice management software. Johnson, Smith and Sarah are sample names.

**Getting oriented.** The plugin accepts plain-language requests from attorneys and staff to review the calendar and check tasks and deadlines. An attorney begins by asking what is on the calendar this week and which cases have deadlines coming up.

**Catching up on one case.** Looking up a matter and summarizing a case are also supported, so the next request is: "Catch me up on the Johnson case: status, recent notes, open tasks, and what's been billed so far."

**Reading a document.** Claude can be asked to find and read case documents, with text extraction and content search depending on the firm's MyCase plan. The attorney asks: "Find the signed engagement letter for the Smith matter and pull out the fee terms."

**Making changes on the Advanced plan.** If the firm has the Advanced MyCase plan, the attorney can log 1.5 hours on the Johnson case for drafting a motion to compel. A single request can also carry several steps: "Move the Smith case to Discovery, add the March 3 hearing at 9am to the calendar, and create a task for Sarah to prepare exhibits by Friday."

For building out case records, the plugin's listed tools include these:

```
create_case
create_case_document
create_case_note
create_case_stage
create_case_status_update
create_case_subfolder
```